Every month a marketing manager at an online retailer reruns the same long queries, pastes fresh numbers into a report and loses most of a week. He wonders whether anyone in a similar job has gotten out of this chore.

Daisy Zhang, head of growth marketing at the AI-powered video editing platform Descript, described doing so. Descript uses Claude Tag, which is Claude working in Slack, and its answers there are grounded in Descript's dbt models. In Anthropic's Claude Tag guide for startups (November 13, 2026), Zhang said:

"I used to write complicated SQL and refresh the numbers by hand every week or month. Now I’ve replaced several data-team dashboards with my own Claude artifacts, and I no longer refresh them by hand."

The guide reports that her recurring reporting prep went from days to hours. That result is hers, at a company whose data team builds the context behind self-serve.